A volunteer maintainer of an open-source library has just edited the file that tells the build service what to run. She is unsure the edit is correct and would like a check before relying on it.

That file, in a CircleCI project, is `.circleci/config.yml`. The CircleCI MCP Server, the hosted connector that links Claude to CircleCI, can act as a config helper: it assists with validating and troubleshooting a `.circleci/config.yml` setup. Its tool list includes `validate_config`. With the connector added to Claude, the maintainer can ask whether her configuration is valid and work through any problems in the same conversation, without running CLI commands herself.